Where a conversation gets shortened, in your code or on the server, decides whether it is safe on Claude models with preserved thinking, including Claude Haiku 5.5 and Claude Fable 5.2. A function in your application that rewrites a tool result makes the thinking blocks after it invalid and risks a 400 error. Two Claude API features are not counted as rewriting a tool result: server-side context editing and server-side compaction. When migrating an agent that prunes its own history to one of these models, replace the prune with server-side compaction.